**Decision guide: what to state in a Claude Opus 5 prompt**

Several behaviors of Claude Opus 5 respond to direct wording. Find the situation and apply the matching change.

**Users of a multi-turn product want shorter answers.** A short conciseness instruction does the job on Claude Opus 5:

```text
Keep responses focused, brief, and concise. Keep disclaimers and caveats short, and spend most of the response on the main answer. When asked to explain something, give a high-level summary unless an in-depth explanation is specifically requested.
```

**That instruction sits in a lengthy system prompt.** Back it up with a small reminder placed near the prompt's end:

```text
<tone_preference>
Keep outputs reasonably concise.
</tone_preference>
```

**An agent should give more progress updates, or phrase them differently.** Spell out what an update looks like and include examples. Showing the wanted style tends to be more effective than telling Claude Opus 5 what not to do.

**A code reviewer is reporting too little.** Look for phrases like "be conservative" or "only report high-severity issues," which Claude Opus 5 might obey to the letter. Request all findings, then filter them in a separate pass.

**A spreadsheet or deck has to match a company format.** Claude Opus 5 builds well-structured slide decks and handles complex multisheet spreadsheets with non-trivial formulas. Give it the particular styles or templates in the prompt so that it can follow them.